Chat works in the browser, yet Cowork and Claude in Chrome fail for everyone at a textile-inventory software company. The trouble began when an owner limited the Claude Enterprise organization to the address of the office proxy.

The proxy's routing is the place to look. Four features connect through the host `bridge.claudeusercontent.com`: Claude in Chrome, Cowork, Remote Tools, and work across apps in the Office add-ins. The Claude Enterprise IP allowlist (beta) checks the public address of each covered request. If the proxy sends that host out through a different address than it uses for `claude.ai` and `api.anthropic.com`, that address has to be listed too.

An owner adds it with **Add IP range** under **Organization and access** in claude.ai. Changes can take up to 15 minutes, and longer for already open connections, the Office add-ins, and Remote Tools.